A fintech team writes a dashboard that manages internal plugins. Its error handler matches a fixed list of code strings and crashes on anything else.

That design is fragile against the Plugins API for Claude Enterprise, because new `error_code` values might be added. The API sets `error.details.error_code` when one HTTP status has several causes that call for different handling. For example, `plugin_name_taken` and `scan_pending` both use `409`.

The handler should check known codes first, then fall back to the HTTP status for any code it does not recognize. An unfamiliar code on a `400` gets the dashboard's ordinary `400` handling. An unfamiliar code on a `503` gets ordinary `503` handling, which is to retry with backoff, up to a limit the team sets, if the request is safe to repeat.